**Q: Smaller context means a smaller bill, so my plan is to set the SDK's compaction trigger as low as it will go. Any catch?**

There is one. With SDK-based compaction in the Anthropic Python SDK, `tool_runner` replaces the conversation history with a summary when usage exceeds `context_token_threshold`, a key of `compaction_control`. The Claude Cookbook of November 24, 2025 warned against setting that threshold too low, because the summary itself could then be large enough to trigger another compaction. Its support ticket example used 5,000 tokens, but that number was chosen for demonstration and is not a general recommendation; the default is 100k. In practice, try several values on your own workflow and keep the one that works best. For Opus 4.6, server-side compaction is the recommended route.